Because merging codes later is easier than splitting them, an analyst should apply descriptive codes generously while working systematically through every observation, quote and data point. Codes that relate to one another are afterwards gathered into candidate themes, each expressing something important about the data with respect to the research question. These two stages, initial coding and theme development, belong to the thematic analysis method in synthesize-research, a skill of the product-management plugin in anthropics/knowledge-work-plugins.